To list a Model Context Protocol (MCP) server, a catalog has to record what the server is called, where it lives, how to run it, and what it does. A unique name like `io.github.user/server-name` answers the first question. An npm package name or a remote server URL answers the second. Command-line arguments and environment variables cover execution, while a description and capabilities help with discovery. The MCP Registry, still in preview, keeps all of this in its standardized `server.json` format.